Users can be spared an empty screen while Claude works on their request. A Claude API application can display the running tool, progress updates or a summary of the model's thinking, and it can stream the reply. These choices minimize perceived wait time. Long conversations bring another kind of pause, when a turn stalls until a summary is finished; the fix for that is to compact in the background.